**Getting a validation report for a plugin marketplace in TypeScript**

To validate a plugin marketplace with the Anthropic TypeScript SDK and receive a `PluginMarketplaceValidationReport`, pick between two POST endpoints: /v1/organizations/plugin_marketplaces/validate_repository and /v1/organizations/plugin_marketplaces/validate_archive. Neither URL contains a marketplace ID, and neither SDK signature has a positional ID argument. The repository endpoint is reached through `client.organization.pluginMarketplaces.validateRepository`, and the archive endpoint through `client.organization.pluginMarketplaces.validateArchive`.

```ts
const repoReport = await client.organization.pluginMarketplaces.validateRepository({ ...params });
const archiveReport = await client.organization.pluginMarketplaces.validateArchive({ ...params });
```